Sergei, an engineer at an insurance broker, had his agent write down intended values in `field_values.json` before filling PDF forms. Bad forms still came out, since nothing tested that file before the fill step ran.

His Agent Skill, the `SKILL.md` instructions the agent follows, has a plan and an execution but lacks the middle of plan-validate-execute, the pattern for batch or destructive operations. The key ingredient is a validation script that checks the plan against the source of truth. Here the plan is `field_values.json`, and the source of truth is `form_fields.json`, which is extracted from the form itself:

```bash
python scripts/validate_fields.py form_fields.json field_values.json
```

The script confirms three things: every field name exists in the form, types are compatible, and required fields aren't missing. When it fails, the agent revises `field_values.json` and re-validates before filling.